Kenji, a backend developer, switched his own **Web fetch** setting from **Blocked** back to **Default** in Claude Desktop on third-party (3P), yet his open Code session still can't open pages. A long command is running in the background, and that is the reason. In an open Code session, a stricter Web Search or Web Fetch setting applies right away, while a looser one waits as long as work still runs in the session. Once that work ends, the wait is over. Before Claude Desktop 20.10192.0, a looser setting waits until the session next starts.

The Claude tab behaves differently: in an open chat or task there, a changed setting applies from the user's next message. These per-user settings are under **Plugins > Your plugins > Show all**, in **Built-in tools**.